**If my thread can't be continued, can I move the paused turn into a fresh thread? I'm hoping that also lets me change any request fields I like.**

You can move it, but not with free rein. When a Resumable Messages (beta) continue request on a Claude API message thread returns an `error_code` beginning with `thread_`, follow the thread error table. To resume with the full conversation, in a new thread or with no `thread` at all, include:

- `system` and `tools`
- the earlier turns
- the complete blocks
- the same token
- the same beta headers

The limit on which fields can change when resuming still applies in a new thread. A `resumption_` code, a 429 or a 5xx error falls under Resumable Messages troubleshooting instead.